The registered-address limit in Claude Tag's Federated agent access is 5 per organization. Gateways and authorization-server audience addresses are counted together against that number; each kind doesn't get a separate allowance. An organization with three gateways registered, for example, has room for two more addresses, whether those are further gateways or audience addresses for authorization servers.